**Plugin themes in Claude Code are read-only**

A plugin theme is a color theme that a Claude Code plugin supplies, saved by default as `themes/<slug>.json` and listed in the `/theme` picker. It's read-only. A user can still edit one in `/theme`, but Claude Code saves that edit as a copy in the user's own themes directory, and the theme inside the plugin stays as its author wrote it.